**Q: Is there a call that shows how an environment's work queue is doing?**

Yes. The Claude API beta reference names it Get Queue Statistics, and it returns statistics about the work queue for one environment. Send a `GET` request and put the environment's ID in place of `{environment_id}`:

```http
GET /v1/environments/{environment_id}/work/stats
```

The path sits under the same `/work` prefix as the environment's other work endpoints. For the individual entries, use `GET /v1/environments/{environment_id}/work`, which lists the work items in an environment. The `/work/stats` path is the one that reports on the queue itself.